**Code execution tool: batch support and batch pricing**

The code execution tool, which lets Claude run Bash commands and work with files in Anthropic's sandboxed container, may be included in requests submitted through the Messages Batches API. Its tool calls there carry the same price as code execution tool calls in regular Messages API requests. Choosing between batch and regular requests therefore does not change what a code execution call costs.